For Priority Tier customers, `inference_geo: "us"` changes how tokens are counted against committed capacity. The setting restricts inference to US-based infrastructure on Claude 4.6 and later models and carries a 1.1x price multiplier. Under a Priority Tier commitment, every token consumed this way draws down 1.1 tokens from the committed TPM (tokens per minute). Other pricing multipliers, prompt caching among them, affect burndown rates in the same manner, so the US-only multiplier shows up in capacity use and on the bill.